**Q: My unattended Claude Code run refused to remove its git worktree at the end. Why would cleanup be blocked?**

The worktree probably looked as though it held unsaved work. Claude Code 2.1.327 (November 17, 2026) changed `ExitWorktree` to ask before removing a worktree that may hold unsaved work. In don't-ask mode, or when nobody is there to answer, the removal is refused instead, which matches an unattended run.

Three things let the removal proceed in those cases: an allow rule, auto mode, or bypass permissions mode. In an interactive session where you can respond and none of those applies, you get the question rather than a refusal.